**How often a report runs, and what it is measured against**

A report may run a single time (one-off) or repeat weekly, monthly or quarterly. Its numbers may be set against the prior period, the same period last year, a target, or nothing at all. Anthropic's Small Business plugin records the first choice in the `Cadence` field and the second in the `Comparison` field of the report spec, the saved definition that its report-builder skill settles before pulling data.